**Q: I've graded and reviewed a round of evals for my Agent Skill. What evidence should drive the next revision?**

Three sources of signal are available, and each tells you something different:

- **Failed assertions**, the verifiable pass/fail statements that the output didn't satisfy, point to specific gaps: a missing step, an unclear instruction, or a case the skill doesn't handle.
- **Human feedback** points to broader quality issues, such as a wrong approach, poorly structured output, or a result that is technically correct but unhelpful.
- **Execution transcripts**, the full logs of what the model did during each run, reveal why things went wrong.

Draw on all three when deciding how to change the Agent Skill.